`protocol_complete.md`, the concatenated trial protocol produced by Step 5 of the clinical-trial-protocol skill in the anthropics/healthcare GitHub repository, has expected size ranges in the step's quality checks. A file size of 500KB-2MB is treated as typical, and a line count of about 5,000-15,000 lines is treated as appropriate. Both figures are to be verified before the step is finalized.